**Finding the type, algorithm and key of a Managed Agents grant**

Before issuing an MCP access token to a Claude Managed Agents agent, an authorization server must confirm the type of JWT it received and verify the signature with the correct key. That information sits in the decoded header, where a workload authorization grant from Anthropic looks like this:

```json
{"alg": "ES256", "typ": "oauth-wag+jwt", "kid": "key-..."}
```

The type must be `oauth-wag+jwt`, and `alg` must equal the `alg` of the key that `kid` selects. These grants are a beta feature enabled on request.